**Q: I'm about to work through Anthropic's contextual retrieval notebook. What order does it go in, and does it jump straight to the new technique?**

It starts with a baseline instead. The Claude Cookbook guide "Enhancing RAG with contextual retrieval" (September 13, 2024) builds its system in stages after the setup:

1. **Basic RAG**: a simple Retrieval Augmented Generation pipeline that establishes baseline performance.
2. **Contextual Embeddings**: adding context to each chunk before embedding. The guide explains why this works and how prompt caching makes it practical for production, then implements it and shows the improvement.
3. **Contextual BM25**: hybrid search that uses the same chunk context with BM25.
4. **Reranking**: a final step for improving performance.

The knowledge base throughout is a dataset of 9 codebases.